**`depositAccountId` in the TRES `matchApAr` mutation**

`depositAccountId` is a value passed to `matchApAr`, the TRES mutation that links a sub-transaction to an ERP invoice or bill. According to the `tres-invoice-bill-matching` skill in the TRES Finance plugin for Claude Code, it identifies an ERP integration account: the general ledger (GL) account in Xero, QuickBooks Online or NetSuite that the bill will post against. It is not a TRES internal or wallet account. Its foreign key is against `schema_integrationaccount`, and the value lives on `ErpBill.depositAccount` and `ErpInvoice.depositAccount` in this shape:

```
IntegrationAccountQuery { id name type value }
```